A Python developer looking for the methods that send, stream and list Claude Managed Agents session events finds them in the SDK's beta namespace, at `client.beta.sessions.events`. The feature is in beta wherever it is offered, namely on Claude Models on Google Cloud (Anthropic managed), Claude Platform on AWS, Amazon Bedrock and the Claude API. The beta header that goes with it is `managed-agents-2026-04-01`.